`prompts/06-post-parity.md`, titled "06 — Post-parity burndown", is a prompt in Anthropic's Claude Code Migration Kit (GitHub repository anthropics/code-migration-kit-with-claude-code), a starter kit for large-scale language migrations with Claude Code. It is run only after the kit's Step 6 done-gate and never alongside it. That gate is met when every parity test passes and the original test suite has been re-run clean on the original code, with both counts documented. The prompt's prerequisite is the Step 6 report containing both counts.